**Anthropic.Bedrock 0.11.0: dreaming and MCP Tunnels**

Released on 2026-07-16, version 0.11.0 of Anthropic.Bedrock, the Anthropic C# SDK's package for Amazon Bedrock, contained two API features. One was support for dreaming. The other was support for MCP Tunnels, where MCP stands for Model Context Protocol. The release fell between 0.10.0 (2026-06-09) and 0.12.0 (2026-08-19).